The Claude API's Enable API Key endpoint (`POST /v1/organizations/api_keys/{api_key_id}/enable`) is meant for API keys that are disabled. It does not revive a key that is archived, and it does not revive a key that has expired, since neither can be turned back on. A disabled key is the case the endpoint handles, setting that key's `status` to `active`, except for a disabled Admin API key, which only the Console can turn back on.